# Choosing where to restrict documents for the Claude Office add-ins

An admin who wants Claude for Excel, PowerPoint, Word, and Outlook to stay away from certain content has three possible places to configure that. The right one follows from how the organization manages the add-ins and connects to Claude.

| Your situation | Where to configure |
| - | - |
| Enterprise plan, and members sign in with an account in your Claude organization | Sensitivity label blocking in Claude Organization settings |
| The add-ins are managed from the Enterprise Admin Console | Document access policies on the console's Office Agents page |
| The connection runs through Amazon Bedrock, Google Cloud Vertex AI, Microsoft Foundry, an API key, or a gateway | `access_policies` |

**What the first option does.** With sensitivity label blocking, the organization selects Microsoft Purview sensitivity labels. Claude declines to read any document or email while it has one of them, and a message appears in the task pane instead. The option is available on Enterprise plans, and the sign-in matters: the add-ins block labels for members who are signed in with an account in the Claude organization that chose those labels.

**When two Claude organizations share a tenant.** More than one Claude organization can connect the same Microsoft Entra tenant. In that case the add-ins block every label that either organization picked. A member may therefore find a document blocked by a label that is missing from their own organization's list, because the other organization selected it.

**What the first option does not do.** Label blocking leaves some files and surfaces unchecked. Keep your organization's own access controls in place, because this setting is not meant to stand in for them.